**Building a `SearchResultBlockParam` in Python**

`SearchResultBlockParam` is the Anthropic Python SDK type for a `search_result` block, which makes your own text citable in the Claude Messages API. It takes `type`, `source`, `title`, a `content` list of `TextBlockParam` items, and optional `citations` settings. Both types come from `anthropic.types`.

```python
from anthropic.types import TextBlockParam, SearchResultBlockParam

result = SearchResultBlockParam(
    type="search_result",
    source="https://docs.company.com/quickstart",
    title="Getting Started Guide",
    content=[TextBlockParam(type="text", text="Generate an API key from the dashboard.")],
    citations={"enabled": True},
)
```

Put several of these in one user message, end it with a `TextBlockParam` holding the question, and make one `client.messages.create` call.